**`inferenceIdpOidc` in Claude Code managed settings**

`inferenceIdpOidc` is a managed setting behind the company sign-in through device management that Claude Code 2.1.347 added on December 14, 2026. An admin sets it in managed settings together with `ANTHROPIC_BASE_URL`. With both in place, people sign in to Claude Code through the company's identity provider, and no `apiKeyHelper` script is needed.